Slang and the phrasing of questions differ significantly among Spanish speakers in Chile, Argentina, Colombia and Mexico, which matters for a sales platform that operates across Latin America. Vambe handled those variations without separate models or extensive fine-tuning, because Claude kept conversation quality steady across regions, according to the Claude Platform case study. That account states the result for Claude in general; the versions it names in Vambe's story are Sonnet 3.5 and Claude Opus 4.5.